The Security posture burst-of-changes rule, which flags one person making many attestation changes, uses two scopes. It alerts only for a group (one `organization_uuid` and `actor.user_id`) that holds an activity stored since the rule's last run. It counts, however, over every Compliance API Activity Feed activity in your security information and event management (SIEM) system, so a late arrival joins a burst stored earlier. The window runs on `created_at`, which measures the person's pace and not your ingestion's.